`"async_tools": null` is not an accepted value when you create a session in Claude Managed Agents (beta, header `managed-agents-2026-04-01`). The API rejects it with status 400. For a session without async tools, omit the field or set it as follows:

```json
"async_tools": {"type": "disabled"}
```

With either approach, the response has `{"type": "disabled"}`.